# Three accounts, three outcomes: a Linked billing case study

A meeting-notes product invites three customers to try Linked billing, the beta Claude Platform OAuth feature that lets a customer cover its Claude API usage in the product from its own Claude organization. The eligibility rule is short: the organization must pay Anthropic directly for API usage, by prepaid credits or invoiced billing.

**Harbor has only a Claude subscription.** With no Claude API access of its own, it's stopped at the start and can't link the app at all.

**Northfield is billed through a cloud marketplace.** Organizations billed through AWS, Google Cloud, or Azure marketplaces can't be charged this way. The refusal comes at one of two moments: during linking, or on each request billed to them afterward. Northfield's link completes, and then every billed request is refused. A finished link was never evidence that it could be billed.

**Tessel pays Anthropic directly with prepaid credits.** It's eligible, but the kind of credit still matters. If its purchased credit runs out, the monthly API credits from a Claude Max, Ultra, or Team plan can't take over, and neither can credits from Anthropic's partner, VC, or startup programs.

Payment eligibility isn't the only screen. A customer's zero data retention (ZDR), business associate agreement (BAA), customer-managed encryption keys (CMEK), and IP allowlist don't extend to requests billed to it. Any customer that needs HIPAA, FERPA, or customer-managed encryption key coverage for this usage shouldn't be offered the feature, however it pays.